**Designing an inventory table keyed on Claude Tag credential IDs. Any event that would break that key?**

Yes, one to plan for. When a person replaces a credential's secret in claude.ai, the credential gets a new ID and the old one returns `404`. Updates made through the Claude Tag API (beta, Claude Enterprise organizations only) keep the ID. To get the current value, list the Bundle's credentials, shown here in Python:

```python
import anthropic

client = anthropic.Anthropic()

credentials = client.beta.organization.claude_tag.bundles.credentials.list(
    "capp_011CZkZjLP1cWxj5EtMmdgbq"
)

for credential in credentials:
    print(credential.id, credential.display_name)
```

The list comes back newest first and also covers credentials that people added outside the API, so your inventory can refresh its stored IDs from it.